"Migrating from the OpenAI Agents SDK" is recipe 04 of the Claude Agent SDK cookbook in anthropics/claude-cookbooks, with the notebook `04_migrating_from_openai_agents_sdk.ipynb`. It ports an existing OpenAI Agents SDK application to the Claude Agent SDK, using a single expense-approval agent as its example while both SDKs run live. The recipe maps `@function_tool`, guardrails and `Runner.run` to their Claude equivalents. Its single-agent port covers custom tools, input/output guardrails, multi-turn sessions and durable resume.